**With type `bearer`, Claude Tag surely adds the "Bearer" prefix for me? I planned to send only the raw token from Python.**

Don't count on that. When you add a `bearer` credential to a Claude Tag Bundle, the header's `value` must be the whole value, including any scheme such as `Bearer`. This Python SDK call to the Claude Tag API (beta, Claude Enterprise organizations only) writes the prefix out:

```python
import os
import anthropic

client = anthropic.Anthropic()
secret = os.environ["BILLING_API_KEY"]

credential = client.beta.organization.claude_tag.bundles.credentials.create(
    "capp_011CZkZjLP1cWxj5EtMmdgbq",
    display_name="Billing API",
    allowed_hosts=["billing.example.com"],
    auth={
        "type": "bearer",
        "headers": [{"name": "Authorization", "value": f"Bearer {secret}"}],
    },
)
print(credential.id)
```

The first argument is the Bundle's `capp_` ID. The secret comes from an environment variable, and the printed ID identifies the new credential.